**I have a `db-agent` subagent in Claude Code that needs a database connection set up first and cleaned up afterward. What would that config look like?**

Put two lifecycle hooks in `settings.json`: one on `SubagentStart`, which fires as a subagent begins, and one on `SubagentStop`, which fires when a subagent completes.

```json
{
  "hooks": {
    "SubagentStart": [
      {
        "matcher": "db-agent",
        "hooks": [
          { "type": "command", "command": "./scripts/setup-db-connection.sh" }
        ]
      }
    ],
    "SubagentStop": [
      {
        "hooks": [
          { "type": "command", "command": "./scripts/cleanup-db-connection.sh" }
        ]
      }
    ]
  }
}
```

Notice the difference between the two entries. The start hook has the matcher `db-agent`, so the setup script runs only when that subagent starts. The stop hook has no matcher, so the cleanup script runs when subagents stop in general and isn't tied to `db-agent`. The `web-fetch` subagent is an exception to these hooks.